The month-end-prep skill in Anthropic's Small Business plugin skips its Step 5a payroll cross-check when no payroll connector (Gusto or QuickBooks Payroll) is connected. The close packet then has no `Payroll` sheet, the summary says "no payroll connector", and the ledger's payroll expense lines still appear in the P&L, unchecked. When the Desktop connector used for receipts is missing, Claude asks the user to confirm receipt status for each flagged expense.